**The completion notification fired. Safe to report the score?**

Not until you have looked at the files. In a `/claude-api hillclimb` round the eval runs as a background command, and the notification arrives when that command exits, which doesn't prove that every case ran. Verify two things on disk in the round's directory, written `vN/`. First, `vN/results.jsonl` should have N×R rows, meaning the number of cases times the number of repetitions per case. Second, `vN/summary.json` should exist. When the row count is short, re-launch the same runner command, which resumes from where it stopped, and trust the score only once both checks pass.